Stored memory and a document that teammates can modify have something in common: the user wouldn't expect Claude to trust them. When a Claude API application appends context to a conversation, as it does to keep earlier reasoning valid on preserved-thinking models like Claude Haiku 5.5 or Claude Mythos 5.2, that expectation determines placement. A file the user expects Claude to follow can be sent in a user message. Memory, shared editable files and similar text are delivered solely through the block that returns tool output, `tool_result`.